**Besides topics, can Field monitor tell me which authors are worth paying attention to? Also, where would I read that?**

It's part of the template. The Field monitor agent, a Claude Managed Agents quickstart, is instructed to list the people whose posts drove the most discussion during the lookback window, which defaults to 7 days. The prompt calls this the "who to follow" delta and names three measures of discussion: HN points, citations and RT velocity. This list is kept separate from the themed clusters of findings.

For reading, go to Notion. The agent's final step is to write a dated digest page under the team's field-watch database, and the template connects to Notion through the MCP server at `https://mcp.notion.com/mcp`.